**Is there a single switch that only blocks Slack users without Claude accounts from DMing Claude on our bill?**

Claude Tag has three controls that stop those organization-billed DMs, and each changes something else too:

- **Turn on the restriction toggle.** Members without a Claude account in your organization lose Claude in channels as well.
- **Turn off Allow direct messages.** Members who have connected a Claude account can't DM Claude either.
- **Turn off Enable Claude Tag in this workspace**, or, for a workspace that follows the **Slack** page, **Respond in all channels** (or **Respond in channels**). Claude stops responding in every channel that follows that switch.

All three apply to members who have already started DMing Claude. Choose the one whose side effect you can accept.